A developer running Claude Managed Agents sessions on Claude Platform on AWS has no storage geography to select. Those sessions operate with the value `"us"`, and the platform provides no way to configure it. The setting in question is workspace geo, which covers data at rest and endpoint processing. It is independent of `inference_geo`, the separate control for where model inference runs.